**Q: New to dynamic workflows in Claude Code. If I run out of usage halfway through one, do I lose the agents that were working?**

That was the old outcome, and it was fixed. Claude Code 2.1.271 (September 14, 2026) improved dynamic workflows so that hitting your usage limit paused the workflow instead of dropping the affected agents. Once the limit reset, the workflow continued automatically, with no manual restart needed for it to resume.

The improvement did not get around the limit: the work waited until the reset. On a version older than 2.1.271, the affected agents were dropped, so check `claude --version` before you count on the pause-and-continue behavior for a long run.